**HIPAA-enabled org. Called a feature that isn't HIPAA eligible and got a normal response, no error. Safe for PHI?**

No. On the Claude API, a feature that isn't HIPAA eligible stays outside HIPAA readiness whether or not the request succeeds, so keep protected health information (PHI) out of it. Some such requests return a `400` error and others go through. Requests that include the browser use tool aren't blocked, though the tool isn't covered. By contrast, a HIPAA-enabled organization that sends the `thinking-display-titles-2026-12-01` beta header gets a 400 error. Check each feature's HIPAA eligibility before sending PHI.